While tidying up a Zoom chat account for a marketing agency, a contractor named Lucía wants her script to read a channel's retention setting and then change it. Her app currently holds only user-level channel permissions.

Those are not where the calls are listed. The Zoom plugin in Anthropic's knowledge-work-plugins repository includes a reference of classic OAuth scopes, the named permissions an app requests. Among the `chat_channel` scopes there, Get retention policy of a channel appears only under two admin scopes, `chat_channel:read:admin` and `chat_channel:write:admin`. Update retention policy of a channel appears only under `chat_channel:write:admin`. The scopes `chat_channel:read`, `chat_channel:read:member` and `chat_channel:write` list neither API.

A script that only reads the policy could use `chat_channel:read:admin`. Because Lucía also changes it, she requests `chat_channel:write:admin`, which lists both calls.